The finance lead at a dental-scheduling startup has asked that the new appointment-rescheduling agent not add another vendor invoice or another set of keys. Engineers there already sign their service calls with AWS credentials and would like the agent to work the same way.

Claude Managed Agents on Amazon Bedrock meets both wishes. On that platform AWS operates the service and AWS bills for it, so the charges come from AWS. The application sends its requests to Amazon Bedrock and signs each one with the team's AWS credentials; for SDK use, these are the credentials of an IAM role.

One condition belongs in the team's planning: Claude Managed Agents is available on Amazon Bedrock in beta.